`claude plugin validate` accepted additional manifest fields as of Claude Code 2.1.120 (April 28, 2026). In `marketplace.json`, the command began allowing `$schema`, `version`, and `description` at the top level. In `plugin.json`, it began allowing `$schema`. The two files differed in this change: three keys were newly accepted for the marketplace file and one for the plugin file.

```bash
claude plugin validate
```